Two pages in about two minutes was the first result when an Anthropic product marketer asked Claude to read a Slack thread and write the one-pager requested in it. The draft explained the feature in plain terms, laid out its business case, described what implementation involves, and added an appendix holding more detailed information. The marketer was Hema Thanki, and she made the request by tagging @Claude through Claude Tag, as told in an Anthropic article from August 2026.